A woodworking forum answers archived tool-safety questions in bulk. Its Python script counts everything marked successful as done, so declined questions slip through with the real answers. The developer needs a condition that separates them.

In the Anthropic Python SDK, `client.messages.batches.results(batch_id)` yields one entry per result of a Claude Message Batch, and each entry has a `custom_id` and a `result`. A request declined by a safety classifier is reported as `succeeded`, so the type alone can't identify it. The test has two parts, in this order: `result.type == "succeeded"`, then `result.message.stop_reason == "refusal"`.

```python
client = anthropic.Anthropic()
batch_id = os.environ["MESSAGE_BATCH_ID"]

refused = []
for entry in client.messages.batches.results(batch_id):
    result = entry.result
    if result.type == "succeeded" and result.message.stop_reason == "refusal":
        refused.append(entry.custom_id)
```

`MESSAGE_BATCH_ID` must hold the ID of a batch that has ended. The collected IDs identify the questions to send to another model.